Halt text is the exact wording that answers each skipped action when an earlier action in the same computer use batch (several `tool_use` blocks in one response) has failed. For Claude's `computer_toolset_20260801`, the result looks like this, with the string unchanged:

```json
{
  "type": "tool_result",
  "tool_use_id": "toolu_01Xf5W1sD8Q9aBcJ7kLmN2pQ",
  "toolset_name": "computer",
  "is_error": true,
  "content": "Not executed: an earlier computer action in this turn failed."
}
```

The browser use tool defines a separate halt text of its own.